**Writing code against the CoDesign engine. The api skill is just conceptual overview material, right?**

No. In the CoDesign plugin from the Claude marketplace, the api skill holds what its description calls "Authoritative TypeScript signatures for the CE.SDK CreativeEngine." It is a precise reference for the methods called on the engine, written as `engine.*`. The description says to use it whenever one of three things is needed for such a method: the exact signature, the parameter types, or the return type. Prose explanations and concept docs belong to a different CoDesign skill, named guide.